PubMed searches at strategic points for validation, a tangible 1-2 page document from every skill, and evidence behind claims about generality and feasibility reflect three design principles: literature integration, concrete outputs and scientific rigor. Four more sit alongside them. They are conversational entry through three clear starting points, thoughtful interaction (clarifying questions, and more input when confidence is low), building specificity through targeted questions, and flexibility. Together these seven principles guide the scientific-problem-selection skill in the Bio-Research plugin of Anthropic's knowledge-work-plugins repository.